`/video_management/channels/{channelId}/videos` and `/video_management/playlists/{playlistId}/videos` are the Zoom Video Management API paths for the videos of one channel and of one playlist. Each supports GET to list videos, POST to add them and DELETE to delete them. The Zoom plugin for Claude files all six operations under the Videos tag of its reference.

```
GET    /video_management/channels/{channelId}/videos     ListChannelVideos
POST   /video_management/channels/{channelId}/videos     AddChannelVideos
DELETE /video_management/channels/{channelId}/videos     DeleteChannelVideos
GET    /video_management/playlists/{playlistId}/videos   ListPlaylistVideos
POST   /video_management/playlists/{playlistId}/videos   AddPlaylistVideos
DELETE /video_management/playlists/{playlistId}/videos   DeletePlaylistVideos
```